Lucía runs tooling for a consulting firm. Most of her report-building workflow is a tidy sequence, but one stage needs several AI agents comparing discoveries as they go. She wants a known way to mix the two.

Anthropic's April 10, 2026 post on multi-agent coordination patterns describes two hybrids. The first, which it calls common, uses orchestrator-subagent (a coordinator dispatching bounded subtasks) for the overall workflow, with shared state (a store all agents read and write directly) for a collaboration-heavy subtask. That matches Lucía's case: the coordinator runs the sequence, and the collaborative stage works through a shared store. The second hybrid uses a message bus, where a router delivers published events to subscribers, for event routing, with agent team-style workers, which sustain multi-step work and keep their context, handling each event type.